Turning the focus view on or off from a phone or browser changes just the Claude Code session you're connected to; your saved selection stays as it was. Over Remote Control, on Claude Code v2.1.281 or later, set the state explicitly with `/focus on` or `/focus off`, or send `/focus` by itself to flip it.